`resized_size` does double duty in Python code that works with Claude API image coordinates. Before upload it gives the size to resize to. After a response it recovers the dimensions of the image Claude processed, given the uploaded width and height and the called model's tier limits. The defaults fit the standard resolution tier; high-resolution-tier models need `max_edge=2576` and `max_tokens=4784`.

```python
import math


def count_image_tokens(width: int, height: int) -> int:
    return math.ceil(width / 28) * math.ceil(height / 28)


def resized_size(
    width: int,
    height: int,
    max_edge: int = 1568,
    max_tokens: int = 1568,
) -> tuple[int, int]:
    def fits(w: int, h: int) -> bool:
        return (
            math.ceil(w / 28) * 28 <= max_edge
            and math.ceil(h / 28) * 28 <= max_edge
            and count_image_tokens(w, h) <= max_tokens
        )

    if fits(width, height):
        return (width, height)
    if height > width:
        resized_h, resized_w = resized_size(height, width, max_edge, max_tokens)
        return (resized_w, resized_h)

    aspect_ratio = width / height
    lo, hi = 1, width
    while lo + 1 < hi:
        mid = (lo + hi) // 2
        if fits(mid, max(round(mid / aspect_ratio), 1)):
            lo = mid
        else:
            hi = mid
    return (lo, max(round(lo / aspect_ratio), 1))
```